Working on a library and the service that uses it does not require two Claude Managed Agents sessions, because one session can mount several GitHub repositories. A Go program adds one entry per repository, each naming a URL, a mount path and a token:

```go
var resources []anthropic.BetaSessionNewParamsResourceUnion
for _, name := range []string{"library", "service"} {
    resources = append(resources, anthropic.BetaSessionNewParamsResourceUnion{
        OfGitHubRepository: &anthropic.BetaManagedAgentsGitHubRepositoryResourceParams{
            URL:                "https://github.com/org/" + name,
            MountPath:          anthropic.String("/workspace/" + name),
            AuthorizationToken: "ghp_your_github_token",
        },
    })
}
```

The finished `[]anthropic.BetaSessionNewParamsResourceUnion` goes into the new session's `Resources` field.